A team's event-ticketing prototype works in demos. One Python `for` loop reads a Claude Managed Agents stream, runs custom tools (the app's own functions) according to `evaluated_permission`, and breaks when the turn ends. They ask whether it can serve real customers.

That basic loop has known gaps. It doesn't handle dropped streams or restarts, and it stops on a tool error or a failed send. If an interrupt closes a call before the tool starts, say while staff are approving a refund, the tool still runs.

Anthropic's reference custom tool loop covers all of these. It keeps each call's state from the session's own events, reconnects and retries failed sends. Start from it for a client that real users depend on, if a call can need approval or take over 325 seconds. It requires Python 3.11 or later and `anthropic` 2.19.0 or later.